Residual spread, as defined in the `/analyze-bond-rv` command of the LSEG Financial Analytics Plugin, is a bond's G-spread minus the credit curve spread at the matching maturity. The G-spread is computed from the risk-free yield curve interpolated at the bond's maturity, and the credit curve spread comes from the `credit_curve` tool. The command reads the sign of the result directly: a positive residual means the bond is cheap, and a negative residual means it is rich.